Covered Models depart from the default on the Claude API, where conversation content (prompts and Claude's outputs) is not retained. These models require 30-day data retention, unless your organization qualifies to use them with zero data retention. Anthropic includes them in the list of what legacy zero data retention (Legacy ZDR) does not cover, and the model-specific data retention requirements give the Legacy ZDR rule for each model individually.